**Q: Weird one: I rewound a Claude Code conversation, quit straight away, and later the messages I'd rewound past were back. How do I get rid of them?**

That can happen when you exit after a rewind without sending another prompt. To remove the returned messages:

1. Run `/rewind` in that session.
2. Select the prompt you had rewound to.
3. Choose **Restore conversation**.
4. Send Claude a prompt before you exit.

Skipping the last step means the messages can come back again. Your code isn't affected by any of this: files you restored remain in the state the rewind left them in.